Sam's payments team replaced its whole deployment system six weeks ago, and he'd rather the new playbooks ignore outages from the old one. In Phase 1 (Mine) of the `oncall-setup` skill in Anthropic's oncall-kit, Claude asks one scope-and-consent question before reading anything. The message names exactly what it will read: the pager's incident history, the incident threads and alert traffic in the named bound channels, and any postmortem docs the user points to. It offers a window of 30, 60 or 90 days and asks whether to exclude a channel, a specific incident or a time range. Sam can choose 30 days or exclude the earlier period.

The skill tells Claude to honor exclusions absolutely, not to quote individuals or read unnamed channels, and to say what it actually covered if retrieval falls short of the agreed window.